# Architecture decision record: serving agent sessions from our own machines

## Context

Our build agent needs tools that are installed on our Linux hosts. Claude Managed Agents supports this through `self_hosted` environments, which prebuilt workers serve from machines that we operate.

## Decision

We will create a `self_hosted` environment and serve it with the `ant` CLI. The CLI has two worker commands. `ant beta:worker poll` claims work items from the environment's queue, and `ant beta:worker run` handles one claimed session and exits. We start with `poll` alone, running sessions in process, and keep `run` available as the entrypoint if we later want a sandbox for each session.

```bash
ant beta:worker poll --workdir /workspace
```

The `/workspace` directory has to exist before the worker starts.

## Platform status accepted

Managed Agents is a beta feature on both platforms that offer it, the Claude API and Claude Platform on AWS. Its beta header is `managed-agents-2026-04-01`.

## Model options

The agent will use `claude-opus-4-8` at first. Other supported model IDs that we may evaluate include:

- `claude-fable-5-2` and `claude-mythos-5-2`
- `claude-opus-5-6`, `claude-sonnet-5-6` and `claude-haiku-5-5`
- `claude-opus-4-7`, `claude-opus-4-6` and `claude-sonnet-4-6`
- `claude-opus-4-5-20251101` and `claude-haiku-4-5-20251001`

The last two IDs carry a date suffix, so we write them in full in configuration.

## Consequences

A session is a stateful resource, and its transcript persists until we delete it. Someone on the team therefore owns deletion of old sessions' transcripts. Managed Agents is not eligible for zero data retention (ZDR), apart from one exception, which is self-hosted Managed Agents under Legacy ZDR. Running the worker ourselves does not by itself place a deployment within that exception.